Between 1 hour and 90 days is the range available for giving an uploaded file a limited life on the Claude Files API. Expressed in whole seconds, that is 3,600 through 7,776,000, and the clock starts at the upload. Because a file's expiry can't be extended or shortened afterward, the value has to be decided up front. It is passed at upload time as `expires_in_seconds`; for example, `expires_in_seconds: 86400` means one day.